**Q: Reddit Ads Optimizer – Automations.app is basically just an ad copy writer, right?**

No, drafting creative is one of four jobs. According to its listing in the Claude marketplace, the Reddit Ads Optimizer – Automations.app plugin audits Reddit Ads, reviews community and keyword targeting, and drafts transparent Reddit ad creative. It also diagnoses five areas: Reddit Pixel, Conversions API, attribution, CPA and budget pacing. That puts much of its scope on measurement and spend rather than on writing. The listing says that all of this work happens through nine read-only skills, so even the diagnostic work reports on what it finds rather than making changes itself.